In Claude for Government, a tenant with no verified domain lets only tenant administrators sign in, and their sign-in method is an emailed link. Verifying at least one domain removes this particular restriction, and the tenant administrator does that work under **Domains**. On the tenant admin portal's Readiness page, the check that tracks this condition is named **Register a domain**.